**Q: Since it's my own bucket, Enterprise Frontier Safeguards Transcripts stay there until I delete them, don't they?**

They don't. The setup file for customer-owned storage in Enterprise Frontier Safeguards (EFS, beta) adds lifecycle rules to your Amazon S3 bucket, and those rules expire files on a schedule.

Transcripts and Safety Case summaries expire after 28 days, and their earlier versions are deleted 3 days later. Other Safety Case files last much longer: they expire after 2,555 days, which is about 7 years. That group includes your team's responses. Each earlier version of one of those files is kept for 2,555 days as well, counted from when it stops being the current version.